**Q: If Claude's Code Review finds a serious bug, it blocks the merge, right? I assumed a clean review also counts as an approval.**

Neither is true. Code Review, the Claude feature for Team and Enterprise plans that reviews GitHub pull requests, doesn't approve or block a pull request by itself. A review reports what it found through inline comments ranked by severity and a check run on the pull request.

To connect the outcome to your approval process, use a Claude Approvals policy file. That file is where you set who has to approve a pull request based on the review's result.